# How to attach a Claude Tag Bundle to Slack

A newly created Bundle in the beta Claude Tag organization API grants nothing and is attached to nothing. The link between a Bundle and a Slack channel or Slack workspace is called a Bundle Target. These steps create one and confirm it.

**1. Choose a channel or a workspace.** A Bundle can be attached to a single Slack channel or to a whole Slack workspace. Attaching it to a workspace makes it usable in the workspace and in every channel in that workspace.

**2. Make sure the destination is set up.** The channel or workspace must already be set up before the request is sent, since attaching never sets a channel up. A group direct message cannot take a Bundle at all, and the request returns 400 for one.

**3. Send the Attach Bundle request.**

```
POST /v1/organizations/claude_tag/bundles/{bundle_id}/targets
```

If the Bundle is already attached to that channel or workspace, the response is the existing Bundle Target rather than a new one.

**4. Check the attachments with List Bundle Targets.**

```
GET /v1/organizations/claude_tag/bundles/{bundle_id}/targets
```

The response lists the Slack channels and Slack workspaces the Bundle is attached to, ordered newest first by `created_at`. The list covers only channels and workspaces that the organization owns. When a Bundle is attached to anything else, there is no Bundle Target for that attachment, so it does not appear in the list.